# Code review: a report generator moving to Claude Sonnet 5

This review covers request settings and a system prompt being migrated to Claude Sonnet 5. The relevant fragments are below.

```text
Request settings under review:
temperature: 0.9

System prompt under review:
Use bold lead-ins in the first section.
After every 3 tool calls, summarize progress.
```

**Comment 1, blocking: remove `temperature`.** Claude Sonnet 5 answers with a 400 error when a request sets `temperature`, `top_p`, or `top_k`. Sonnet-class models did not have this constraint before. Delete the line, and check for the other two parameters as well. Tone and variety should now come from instructions in the system prompt.

**Comment 2: recheck the voice.** The pull request says the reports should sound friendly. Long-form prose style might shift with a new model, so test your style prompts against Claude Sonnet 5's baseline. For a warmer, more conversational voice, consider adding:

```text
Use a warm, collaborative tone. Acknowledge the user's framing before answering.
```

**Comment 3: state the formatting scope.** The description asks for bold lead-ins throughout, but the prompt names only the first section. When an instruction for Claude Sonnet 5 should apply broadly, spell out its reach: "Apply this formatting to every section, not just the first one."

**Comment 4: try deleting the summary rule.** The three-tool-call line is scaffolding that forces interim status messages. Claude Sonnet 5 already keeps users informed with regular, higher-quality updates over long agentic traces. Run without the rule first. Should the updates turn out too long, too short, or focused on the wrong content, describe the updates you want in the prompt and include examples.